Claude Models on Google Cloud (Anthropic managed) and Claude Models on Google Cloud (Google managed) have similar names but different OpenTelemetry coverage. The Anthropic managed offering supports tracing for the Messages API and for Managed Agents. The Google managed offering lists support for the Messages API only. Wherever an API is supported, tracing is available on all models. OpenTelemetry is a vendor-neutral standard for recording requests as traces made of spans (steps).